**Self-test: true or false on Claude search results**

These statements concern `search_result` blocks, which carry a developer's own content to Claude for citation. Decide on each before reading the answer.

**1. The prompt must instruct Claude to cite its sources.**
False. Once a block has `"citations": {"enabled": true}`, a supported model such as `claude-sonnet-5-6` cites it automatically. The citations sit on whichever text blocks of the response use the content.

**2. Enabling citations guarantees them for any output format.**
False. When the prompt requests only JSON, the response might come back with few citations or with none.

**3. A wiring diagram can sit beside its caption in a block's `content` array.**
False. Images and other media are unsupported there. Each item must be a block with `"type": "text"` and a `text` string that is not empty.

**4. A search result can carry its own cache control settings.**
True. The block accepts an optional `cache_control` object, and `{"type": "ephemeral"}` is an example value.

**5. Only Opus models support the feature.**
False. The Opus models are `claude-opus-5-6`, `claude-opus-5-5`, `claude-opus-5`, `claude-opus-4-8`, `claude-opus-4-7`, `claude-opus-4-6` and `claude-opus-4-5-20251101`. Support also covers `claude-haiku-5-5` and `claude-haiku-4-5-20251001`; `claude-sonnet-5-6`, `claude-sonnet-5-5`, `claude-sonnet-5` and `claude-sonnet-4-6`; `claude-fable-5-2`, `claude-fable-5-1` and `claude-fable-5`; and `claude-mythos-5-2`, `claude-mythos-5-1`, `claude-mythos-5` and `claude-mythos-preview`.